**What "search results" means in the Claude API**

In the Claude API, "search results" names a feature for passing along what a RAG pipeline retrieved. RAG (retrieval-augmented generation) is the pattern in which an application first fetches relevant material and then hands it to the model. The feature treats those results as first-class content blocks, and support for citations is built in.